**Our Owner is about to revoke a mystery CA on the MCP tunnel. Once it's gone, can I close the ticket?**

Only if the CA gets explained. On a Claude Enterprise MCP tunnel, a listed certificate authority (CA) that nobody can account for calls for the "Revoke an unused certificate" procedure, which you follow with an Owner. That procedure first rules out an old CA that one of your installs still serves, so run it before revoking anything.

If the CA remains unexplained after that check, also respond to it as a compromised MCP tunnel, even though the Owner revoked it. An attacker with a connect token and a setup token can add their own CA and read requests, including OAuth tokens. Notify your Anthropic account team if you suspect a compromise.